Running out of seats on a Claude Enterprise plan with a finite seat pool makes an API invite fail with a 400 error; no purchase is triggered. Add more seats through plan management and send the request again. While seats remain, the lowest tier with availability supplies one, and callers can't request a different tier, because the Admin API's `POST /v1/organizations/invites` accepts no such parameter.